Cox Automotive uses Claude, accessed through Amazon Bedrock, to produce descriptions for vehicle listings. Anthropic's case study of the company reports that sellers who used these AI-generated listing descriptions gave 80% positive feedback. The figure appears among the client and consumer benefits that the case study lists for Cox Automotive, and it concerns sellers' reactions to the descriptions specifically.